**Spotting interrupted API responses in Claude Code telemetry**

Some API responses don't finish normally: either Claude Code stops reading them, or the stream breaks. For those responses the reported `output_tokens` may be estimated, which matters when totaling usage. Claude Code v2.1.349 or later marks the first situation as `"cancelled"` and the second as `"failed"`, and adds no marker to other responses. The marker is the `request_status` attribute on the `claude_code.api_request` OpenTelemetry event.